**`required`, `optional` and `doc:` in `Anthropic::BaseModel`**

`required` and `optional` are the two declarations that add fields to an `Anthropic::BaseModel`, the input schema class of the Anthropic Ruby SDK. Each takes the field name as a symbol and then its type: `required :name, Type` creates a required field, and `optional :name, Type` creates an optional one. The `doc:` keyword attaches a description to the field.

```ruby
class GetWeatherInput < Anthropic::BaseModel
  required :location, String, doc: "The city and state, e.g. San Francisco, CA"
  optional :unit, Anthropic::EnumOf[:celsius, :fahrenheit], doc: "Temperature unit"
end
```